**What exactly is a "client SDK" for Claude, and is there reference material for it? First time working with one.**

A client SDK is a client library: a package you add to your project so that your program calls the Claude API in its own language. Claude Platform's client SDKs come with reference documentation, which covers Python, TypeScript, C# and other client libraries.

The set goes beyond those three. The Claude quickstart also makes a first call through Anthropic SDKs for Java, PHP, Ruby and Rust. Installing one is a package-manager step. In Ruby, for example:

```bash
mkdir claude-quickstart && cd claude-quickstart
bundle init
bundle add anthropic
```

For details on the library in your language, open the Client SDKs reference documentation.